A wildlife station volunteer has a camera pointed at a feeding platform and cannot watch it all day, yet she wants to be told when something happens and to look back through what was recorded. The VideoDB connector for Claude can monitor and search live video. It connects RTSP feeds for continuous analysis and indexing. Recorded moments from the feed can then be searched. For notifications, it sends event alerts to a webhook, a web address that receives the messages, and the user configures that webhook. Her steps would be to connect the camera's RTSP feed, set up a webhook to receive alerts, and later ask Claude to search the recorded moments.